**Q: Someone pasted an app ID in chat and said it's the Anthropic app to authorize on our Azure Key Vault key. How do I know which app is the right one, and what else in our tenant does it ask for?**

Ignore any name or ID sent by email or chat. For Claude customer-managed encryption keys (CMEK) with Azure Key Vault, Anthropic reaches your key through one multitenant application:

- **Name:** `anthropic-cmek-client-us`
- **Client ID:** `8635ae1a-3e5d-44e8-a4ed-e0f614466f87`

Use only this name and client ID. The application requests no Microsoft Graph permissions. After you create its service principal, you can confirm it exists under **Microsoft Entra ID > Enterprise applications**: clear the default application-type filter and search for `anthropic-cmek-client-us`.